`https://api.anthropic.com/v1/agents` responds to two methods in Claude Managed Agents (beta). A `GET` with no body shows the existing agents, and a `POST` with a JSON body creates a new one. For the listing, cURL needs only the URL and the common headers, among them `anthropic-beta: managed-agents-2026-04-01`:

```bash
HEADERS=(
  -H "Content-Type: application/json"
  -H "x-api-key: $ANTHROPIC_API_KEY"
  -H "anthropic-version: 2026-10-21"
  -H "anthropic-beta: managed-agents-2026-04-01"
)

curl https://api.anthropic.com/v1/agents "${HEADERS[@]}"
```